**Q: Okay, my Rust program finally connects to an MCP server, which feels great! Now how do I see what the server can actually do? I'd like a list of tool names.**

Ask the session for the tools. With rmcp, the Rust library for the Model Context Protocol (MCP), `session.list_all_tools().await` returns all the tools that the connected server advertises. Each returned tool exposes its name as `tool.name`, so you can map over the list to collect strings:

```rust
let rmcp_tools = session
    .list_all_tools()
    .await
    .context("Unable to list tools from server")?;

let tool_names: Vec<String> = rmcp_tools
    .iter()
    .map(|tool| tool.name.to_string())
    .collect();
```

In this code, `session` is the value returned by `serve_with_lifecycle` when the connection is made. The call can fail, so the Rust client in the 2026-07-28 MCP tutorial attaches an error message and propagates the failure.